**After closing a tab, should my tool result include a "done" message or a screenshot for Claude?**

Neither. In the Claude API's browser use tool (`browser_toolset_20260801`), the four tab management members (`new_tab`, `switch_tab`, `close_tab`, and `list_tabs`) share one success format: `content` is exactly one `browser_state` block, the structured report of open tabs, with no text and no image. The API writes the text Claude receives. After a successful `close_tab`, the `content` could be:

```json
[
  {
    "type": "browser_state",
    "tabs": [
      { "tab_id": "tab-1", "title": "Documentation", "url": "https://example.com/docs", "active": true }
    ]
  }
]
```

Failures take the reverse shape. Put ordinary error text in `content`, set `is_error: true`, and leave out the `browser_state` block.